**Surely there's no point uploading anything until after Claude has made the planning template? It's just a blank form.**

Upload files when you ask for the template. In the Workflow improvement planner use case for Claude.ai, files about your real processes are required context for that first request. A PDF describing your monthly donor report process or a PDF of your volunteer intake form are good examples. With those documents, Claude has real context to work with, and you avoid getting just a generic template. So attach the files that describe the process you want to improve along with the prompt asking Claude to create the planning artifact.